**Q: So my real project names show up in a Claude Code Receipts report exactly as they are, and I should check them before passing the report along?**

A: Correct. Project names appear verbatim in the report that the Receipts plugin generates from your session transcripts. For that reason, the receipts skill reads the names back to you before you send the report anywhere. If you want a narrower report, use the form `/receipts for <project>` to scope it down to one project. For a project called `myrepo`, the command is:

```
/receipts for myrepo
```